The `matter.md` template in the commercial-legal plugin's matter-workspace skill (anthropics/claude-for-legal) begins with a work-product header, placed before the matter's title. Its text is taken from the `## Outputs` section of the plugin config, and it differs by role. The role is found under `## Who's using this` in the practice-level CLAUDE.md. The template's first line is a placeholder:

```markdown
[WORK-PRODUCT HEADER — per plugin config ## Outputs — differs by role; see `## Who's using this` in the practice-level CLAUDE.md]
```